**Q: We want only some of our organizations to use a particular seat tier in Claude for government. Is there a way to restrict it?**

Yes, you do it through allocations. An organization can put people on a tier from the billing account's pool only for as long as it holds seats on that tier. Provided you can change the account's seat allocations, open the **Seats** page in the tenant admin portal. For every organization that shouldn't have the tier, set the tier to 0 under its name and click its **Save**. If an organization already uses the tier, first give it enough seats on another tier and have its owners move their group mappings, the **New members start here** mark, and the remaining people there.